An architecture firm's agent downloads zoning maps from a city website and opens them in a desktop drawing program. To save code, its developer sends every click Claude requests, web or desktop, to a single function that moves the system pointer to that x and y position.

The two Claude API tools involved measure position differently. With the browser use tool (`browser_toolset_20260801`), coordinates are viewport pixels, meaning positions within the browser's page view. With the computer use tool, coordinates are pixels of the desktop screenshot. Declaring both in one `tools` array doesn't merge those spaces, because the tools work independently.

The fix is to branch before clicking. A call with `"toolset_name": "browser"` goes to the browser automation, which reads the numbers against the viewport. A computer use call goes to the desktop automation, which reads them against the desktop screenshot.